Before approving a new tool for his team, an IT manager at a manufacturing firm wants to know how much of the firewall work it covers. His staff handle traffic rules, address translation, remote access and log review on Palo Alto Networks equipment, and a tool that does only one of those would not be worth adopting.

PanOS MCP, a plugin in the Claude marketplace for controlling PA-Series firewalls and Panorama with AI, states its breadth in its listing: 117 tools across 16 modules. The listing names eight of the areas covered, which are security policies, NAT, objects, VPN, logs, WildFire, GlobalProtect and decryption, and it ends the list with "and more". The manager can tick off rules, NAT, VPN and logs against those names. The figures of 117 tools and 16 modules are the listing's own claim.